Tomasz maintains a support team's internal console, and he wants to put a colored badge beside each permission outcome in an agent's event log. Before choosing colors, he has to know how many outcomes there are and how each is spelled.

In the beta Claude Managed Agents session Events API, the type that holds this outcome is `BetaManagedAgentsAgentEvaluatedPermission`. It takes one of three string values:

```
BetaManagedAgentsAgentEvaluatedPermission = "allow" or "ask" or "deny"
```

So Tomasz needs three badges, keyed on the lowercase strings `"allow"`, `"ask"` and `"deny"`. He copies those values exactly into his mapping table, since a comparison against `"Allow"` or `"denied"` would never match the values this type defines in the beta API.